A user presses "reset" in a chat app, and the next Claude API request carries a freshly rendered `system` prompt. That change is intended. So is a fresh render when a new conversation begins, or on a post-compaction request that includes no thinking blocks. Anywhere else, a different prompt is an edit that costs reasoning on models with preserved thinking (Sonnet 5.5+, Claude Mythos 5.2 and others), which match thinking blocks to the conversation as sent. Since an intended diff resembles an accidental one, the application marks these three deliberate boundaries in its logs.